The CI system at a craft-brewery supply shop killed a job for exceeding its time limit, partway through `terraform apply`. Claude Platform returned no error, so the on-call developer is about to press "re-run."

An interrupted apply with the Anthropic Terraform provider (`anthropics/anthropic`) needs the same care as a create that failed on a server error or a dropped connection. An object that was being created might now exist on Claude Platform and still be missing from Terraform state, Terraform's record of the resources it manages.

Before re-running, the developer checks for the objects that the apply was creating. Any that exist but aren't in state get imported, starting with an `import` block that holds the object's import ID. Skipping the import means the next apply can make a duplicate or fail.